**Q: I assume the Jotform App Builder connector only drafts the app, and that things like payments, permissions and going live have to be handled outside Claude. Correct?**

No, its Claude marketplace listing says otherwise. According to that listing, Jotform App Builder lets you customize layouts, add forms and widgets, manage users and permissions, configure payments and workflows, and publish your app, "all without coding or leaving the chat." Sharing apps is named among its abilities too. One sample prompt on the listing covers payments and getting an app ready to share in a single request: "Update my 'Event App' with attendee registration, payment collection, and event resources, then get it ready to share". Another asks the connector to set user permissions and automate service request workflows in a 'Customer Portal' app.